Asana's AI agents are subject to explicit access controls, just as human users are, and they carry one additional safeguard. According to Asana, an agent's effective access is bounded by the permissions of the person who triggers it. The arrangement lets agents have broad access to public content while minimizing the risk that anyone accesses information the agent learned in a private context.